**How errors are designed in Anthropic's client libraries**

The repository anthropics/anthropic-sdk-typescript holds the official TypeScript SDK for the Claude API. Its contributor guide, CLAUDE.md, sets out error rules that every client library shares, whatever the language.

The first rule concerns identity. When a caller may want to handle a failure separately, that failure has a type or value the caller can match on, in line with the SDK's existing error design. Contributors reuse the existing error types before adding one, although a family of related failures can have a type of its own. The original error is kept as the cause.

Errors for API responses come from generated code. That code maps a response to an error by its HTTP status and, where the spec declares error codes, by its code. If the API returns a code that this SDK version doesn't know, the caller gets the error for the status. Because these errors are generated from the spec, nobody hand-writes one, and a new one is a spec change.

Error text has a separate job, which is to be actionable. A message names the option, where its value came from, and the fix. Each failed check has its own message and includes the actual value, unless that value is a secret.

The text is never a way to tell failures apart. CLAUDE.md forbids matching on an error's text, since that text changes without notice. Two output rules finish the set: secrets stay out of errors, logs, and debug output, and library code never prints to stdout.